**Q: My Zoom meeting listener on Windows only cares about status changes, so overriding `onMeetingStatusChanged` should be enough, shouldn't it?**

It isn't enough. The zoom-meeting-sdk-windows skill in the partner-built Zoom plugin says that a class implementing `IMeetingServiceEvent`, the meeting event interface of the Zoom Meeting SDK for Windows, must implement all 9 pure virtual methods. `onMeetingStatusChanged` is one of them. The skill's example gives the other eight empty bodies and wraps the last, `onAppSignalPanelUpdated`, in `#if defined(WIN32)`:

```cpp
void onMeetingStatisticsWarningNotification(StatisticsWarningType type) override {}
void onMeetingParameterNotification(const MeetingParameter* param) override {}
void onSuspendParticipantsActivities() override {}
void onAICompanionActiveChangeNotice(bool isActive) override {}
void onMeetingTopicChanged(const zchar_t* sTopic) override {}
void onMeetingFullToWatchLiveStream(const zchar_t* sLiveStreamUrl) override {}
void onUserNetworkStatusChanged(MeetingComponentType type, ConnectionQuality level, unsigned int userId, bool uplink) override {}
#if defined(WIN32)
void onAppSignalPanelUpdated(IMeetingAppSignalHandler* pHandler) override {}
#endif
```

Your status logic stays in `onMeetingStatusChanged`, and the remaining methods can stay empty as shown.